Code written for Claude Opus 5 may have relied on `high` effort without ever asking for it, since that is the level Claude Opus 5 applies when none is set. Reusing such code with Claude Sonnet 5.6, Claude Opus 5.6 or Claude Opus 5.5 yields `medium`, the default on those three, where effort determines how deeply the model thinks. To keep `high` in a Claude API call from Java, add one line naming `OutputConfig.Effort.HIGH`:

```java
.outputConfig(OutputConfig.builder().effort(OutputConfig.Effort.HIGH).build())
```